The `user.message` event is how a developer supplies a URL that the agent must fetch when the URL originally came from a custom tool's result. This applies to Claude Managed Agents (beta, `managed-agents-2026-04-01`) sessions with async tools, where such a URL might not count for web fetch as one that appeared in the session. The order matters: first check that the URL is one you expect, and then send it in the `user.message`.